Support for the `output-300k-2026-03-24` beta header, which allows up to 300k output tokens on the Message Batches API, covers nine models in three families:

| Family | Models |
| :-- | :-- |
| Opus | Claude Opus 4.6, Claude Opus 4.7, Claude Opus 4.8, Claude Opus 5, Claude Opus 5.5 |
| Sonnet | Claude Sonnet 4.6, Claude Sonnet 5, Claude Sonnet 5.5 |
| Haiku | Claude Haiku 5.5 |

The capability is in beta, and the 300k figure applies to batch requests.